**Getting more output tokens per second from Claude**

For a request where a high rate of output tokens per second matters, the beta Messages API offers fast mode. On certain models, turning it on also calls for the beta header `fast-mode-2026-02-01`; whether the header is needed depends on the model. The other available mode is `"standard"`. Fast mode is requested by giving the value `"fast"` to the `speed` body parameter.

```json
"max_tokens": 1024,
"speed": "fast"
```